The `resources` argument of the Python SDK's `client.beta.sessions.create` tells Claude Managed Agents (beta) which GitHub repository to mount. Alongside the agent ID and environment ID, it takes a `github_repository` entry with the URL, a mount path and a token. That `authorization_token` serves for both cloning and pushing, and the API does not echo it in responses.

```python
session = client.beta.sessions.create(
    agent=agent.id,
    environment_id=environment.id,
    resources=[
        {
            "type": "github_repository",
            "url": "https://github.com/org/repo",
            "mount_path": "/workspace/repo",
            "authorization_token": "ghp_your_github_token",
        },
    ],
)
```